An engineer on a data-analysis notebook assistant logs token counts for every turn of a long Claude API conversation. He has columns of numbers and no idea what a good session looks like.

Prompt caching reuses the prompt up to a breakpoint, a position marked by `cache_control`. A healthy multi-turn loop leaves a recognizable signature in the response's `usage` object:

- `cache_read_input_tokens` covers the whole prior prefix and grows turn over turn.
- `cache_creation_input_tokens` is roughly the previous assistant output plus the newly appended input, so it stays small relative to the conversation.
- `input_tokens` is just the tail after the last breakpoint.

He can read down his log with those three expectations. The read column should rise as the analysis session lengthens, while the write column follows the size of the latest exchange. A write count near the full conversation size on every request signals a problem.